**Which audience belongs on which token?**

`https://api.anthropic.com` is the audience that a federation rule expects if its audience field was left blank. Otherwise, a JWT used for Claude API access through federation needs the rule's own audience. A stricter requirement applies at `auth.claude.com`, where the JWT may have one audience only, and it has to match the value on your OAuth app's **Client authentication** tab labeled **Expected audience**. In Linked billing (Claude Platform OAuth, beta), that second JWT is called the client assertion.